Late in an on-call shift, a site reliability engineer named Lucía wants a quick look at her organization's Claude API keys. She has a terminal open and no wish to write a program for a one-time check.

The List API Keys endpoint of the Claude API, `GET /v1/organizations/api_keys`, can be called with a single curl command:

```bash
curl https://api.anthropic.com/v1/organizations/api_keys \
    -H 'anthropic-version: 2026-10-21' \
    -H "Authorization: Bearer $ANTHROPIC_API_KEY"
```

The `Authorization` header carries the value of the `ANTHROPIC_API_KEY` environment variable as a bearer token. The `anthropic-version` header, set here to `2026-10-21`, is an optional string for this endpoint. With no query parameters, the command uses the default page size of 20, and Admin API keys are left out because they are listed only when requested.